# Two ways `shrink` refuses in the openshell-policy quickstart

In Anthropic's openshell-policy quickstart for Claude Managed Agents on NVIDIA OpenShell (claude-quickstarts repository), `promote` and `shrink` turn what sessions used into a diff of a profile's `policy.yaml` for a person to read and merge. The evidence comes from a collector that reads the gateway's stream from outside the sandbox. The quickstart's ARCHITECTURE.md lists two open points in which missing records make `shrink` refuse.

| | Gateway restart | Failed `sandbox create` |
|---|---|---|
| Cause | The log buffer is in memory | The dispatch is recorded before the sandbox exists |
| Missing evidence | An audit gap for every sandbox the collector held a cursor for, running or not | The session left no records |
| Effect on `shrink` | Refuses on every profile for a full window | Refuses for the whole window |
| Suggested change | Ignore gaps on sandboxes with no worker at the time | Treat the `reverify` entry written after a create as the sign that a session really started |

A restart costs more than evidence. OpenShell's Docker driver stops every sandbox when the gateway shuts down, and worker connections pass through the gateway, so all sessions on the host are interrupted.

The collector reads the gateway's stream because, on OpenShell 0.1.2's Docker driver, `ocsf_json_enabled` produces nothing on disk: the supervisor cannot create the OCSF log file on its read-only root. The document's guidance for the future is to prefer upstream OCSF output over parsing shorthand, once OpenShell writes that JSON to a place the supervisor can write to, or exports it.